**All or nothing: deferring the browser definition**

Out of the box, Claude's browser use tool (`browser_toolset_20260801`) is not deferred for tool search. Changing that is a whole-toolset decision, because a mix such as `navigate` undeferred and `zoom` deferred breaks the requirement that enabled members agree. If `javascript_exec`, `file_upload`, `read_console` and `read_network` stay disabled, 27 members remain, and each needs the setting in `configs`. The field in question is `defer_loading`, whose default is `false`.